Where does the automatic function-calling loop start? A freelancer asked this while adding Claude to three client projects in one month: a car-rental desk in Java, a bakery preorder page in PHP and a podcast archive in Ruby. The functions were written, but the method that wires them to Claude was hard to locate on the client object.

The feature is the tool runner, which runs tools when Claude requests them and returns the results to Claude. It is in beta, and each of these SDKs exposes it through the beta messages namespace, spelled in that language's style:

- Java: `client.beta().messages().toolRunner(...)`
- PHP: `$client->beta->messages->toolRunner(...)`
- Ruby: `client.beta.messages.tool_runner(...)`

Java chains method calls, PHP follows properties with arrows, and Ruby uses a snake-cased method name. In each case the call receives the model, token limit, messages and tools, and it returns a runner that yields Claude's messages.